**Q: Is there a checklist for bringing each additional department onto Claude Cowork after the pilot, or do we just flip access on for everyone?**

Expand team by team. For every new team, Anthropic's administrator guidance advises three steps:

1. Identify 2–3 high-value delegation workflows, meaning tasks the team can hand to Claude and receive back as finished work.
2. Appoint a local champion, an enthusiastic adopter who helps peers.
3. Deliver tailored onboarding through department-level enablement sessions built around a real task from the team's own work.

On the admin side, add RBAC (role-based access control) groups progressively as teams come aboard. Enable additional connectors, the links between Claude and your apps and services, according to what each team needs.